**Q: Java shop, two services moving to Claude Sonnet 5.6. One of them never had thinking turned on. What effort values should each begin with?**

A: Start the service that ran without thinking at `low`, and start the other at `medium`, which is the default on Claude Sonnet 5.6. The setting is `output_config.effort` in the API, and the Java SDK names it `outputConfig.effort`. PHP matches Java, while C# and Go use `OutputConfig.Effort`. In request JSON, the first service would send:

```json
{"output_config": {"effort": "low"}}
```

Those values are starting points. Test several levels on your own tasks and compare quality and cost, because a level on Claude Sonnet 5.6 might not produce the same amount of thinking as it does on other models.